`skippedLinks` is a field of `RewindFilesResult` in the Claude Agent SDK that counts files skipped during a rewind. On rewinding to a checkpoint, Claude Code deletes the files it created and restores the files it modified to their content at that point. It skips some files, such as symlinks, hard links, files whose parent directory now resolves to another location, and files whose backup it can't read safely. Skips of these kinds are what `skippedLinks` counts. Skipping requires Claude Code v2.1.216 or later.